For a business-school course simulator, a professor has handed over a directory containing her discounted cash flow (DCF) method: an instruction file and a few scripts. The developer needs Claude to use it, but has no idea what identifier a request should reference.

The directory can become a custom Agent Skill, a bundle uploaded to a Claude API workspace. The Python SDK creates one from a directory, and the response carries the identifier:

```python
from anthropic.lib import files_from_dir

client = anthropic.Anthropic()

dcf_skill = client.skills.create(
    files=files_from_dir("/path/to/dcf_skill"),
)
print(dcf_skill.id)
```

The value of `dcf_skill.id` is what later Messages API requests pass as `skill_id`, in a `container` entry such as `{"type": "custom", "skill_id": dcf_skill.id, "version": "latest"}`, together with the code execution tool. The upload must include a `SKILL.md` file with `name` and `description` frontmatter and stay under 30 MB uncompressed.